**Why `/my-tool` has no prefix while `/my-tool:example` does**

After scaffolding a Claude Code plugin with `claude plugin init my-tool`, you may expect every skill in it to be called as `/plugin-name:skill`. That pattern holds for skills placed under `skills/` inside the plugin, such as `/my-tool:example`. One skill is different: you call it as `/my-tool`, and `/my-tool:my-tool` is not its command. The unprefixed one is the root skill, stored at `~/.claude/skills/my-tool/SKILL.md`, which doubles as a personal skill.